**Troubleshooting: a member can't reinstall or use the Claude Science desktop app**

*Symptom.* A member of a Team or Enterprise organization gets a new computer and asks the admin where to download the Claude Science desktop app. Another member wants to reinstall it on the machine they have always used.

*Cause.* The Claude Science desktop app is no longer offered for download. There is no exception for people who had it before: the download is unavailable for installing the app again and for putting it on another computer.

*Check the plan.* Access to the app has ended as well, on a date set by the organization's plan.

- In a Team plan organization, access stopped on December 16, 2026. Pro, Max and Ultra plans lost access on that same day.
- In an Enterprise plan organization, access stopped on January 8, 2027, which was later than the December 16, 2026 date for the other four plans.

*Resolution.* Don't look for an installer. The standalone app has closed, so point the member to Claude, which is where Claude Science is now. If the member's real concern is work saved in the desktop app, send them to claude.ai/move-claude-science, the address for adding that saved work to Claude.